**I have an Admin API key for our Anthropic organization, so I can use it to register an OIDC issuer, right?**

No. The Claude API endpoint that registers one, Create Federation Issuer (`POST /v1/organizations/federation_issuers`), does not accept Admin API keys. It requires an OAuth access token that carries the `org:admin` scope, and there are two ways to get such a token. One is to log in with that scope:

```bash
ant auth login --scope org:admin
```

The other is to obtain the token from a workload identity federation rule. Whichever route you take, send the token in the `Authorization: Bearer` header of the request that creates the issuer.